**"Only proceed when validation passes" as a gate**

"Only proceed when validation passes" is the gating line in a script-based validation loop, used in Agent Skills on Claude Platform that include code. It holds back the next step until the validator script succeeds. The check runs immediately after an edit so that errors are caught early, and a failure branch tells Claude how to respond:

```markdown
3. If validation fails:
   - Review the error message carefully
   - Fix the issues in the XML
   - Run validation again
4. **Only proceed when validation passes**
```